More than 40 million developers, 500,000 organizations, and 98% of the Fortune 500: these are the usage figures that Anthropic's customer case study gives for one API tool. Those users rely on it for building, testing, and managing APIs. The company behind it is Postman, a North American software business of medium size, which builds on the Claude Platform and has AWS as its listed partner.